Six months is the span of the deployment framework that Anthropic offers to organizations rolling out Claude Cowork. The aim is to give every team agentic AI capabilities without having to build something custom for each one. Both the framework and the explanation of this organization-wide approach appear in Anthropic's guide "Building AI agents for the enterprise," introduced on April 30, 2026.